**Escape after posting a comment in Claude Slides or Claude Design**

Escape works in two steps once a comment is posted on a deck or a design. The first press closes the comment box. The second press leaves comment mode, the state in which the next thing you choose gets a comment, and focus returns to the "Comment" button in the artifact panel's header. To close the panel from that button, press Tab until you reach "Close." The keys are identical on Mac and Windows.